# Code review: "why does this update call change nothing?" (Python SDK)

A reviewer questioned this maintenance script for a self-hosted Claude Managed Agents server that runs on Docker Compose. The script uses the Python SDK's `client.beta.sessions` methods.

```python
client = Anthropic()

for session in client.beta.sessions.list(
    agent_id="agent_local_011CYm1BLqPXpQRk5khsSXrs", statuses=["idle"]
):
    print(session.id, client.beta.sessions.update(session.id).updated_at)
```

**Reviewer:** `update` receives only the session ID. Is an argument missing?

**Author:** No. An update session request with no changes resets a session's idle time, and that reset is the script's whole purpose. The loop lists one agent's idle sessions, sends the empty update to each, and prints the `updated_at` value that comes back.

**Reviewer:** What does the reset prevent?

**Author:** On Docker Compose, a session's `/workspace` volume has an idle limit, set by `CMA_SANDBOX_WORKSPACE_KEEP` in `.env`. The default is 7 days. After we unpause an agent, the next check, which happens hourly or at a restart, can delete any volume that is over the limit.

**Reviewer:** Who runs it, and when?

**Author:** An administrator. The request is meant for every session that is idle or `paused`. When the agent has been paused, we wait until its status reads `paused` rather than `pausing`, and we run the loop immediately before the unpause request.

**Reviewer:** Please state the limits in the script's README.

**Author:** Added. The pause gives no cover to volumes of terminated, archived, or deleted sessions, and those sessions can lose them at any moment. A coordinator, meaning an agent that uses this one as a subagent, is also unprotected if nobody paused it. The list of the agent's sessions omits coordinators' sessions too, so this loop never reaches them.